**Questions and answers: using Campfire ERP data in Claude**

*What can a user ask about?*

The Campfire listing in the Claude marketplace says that users can put questions about projects, contacts, and financials in natural language, which means everyday wording. The questions concern data held in the user's own Campfire ERP, an enterprise resource planning system, and the integration searches, analyzes, and retrieves that data directly in Claude.

*Is it limited to answering questions?*

No. The listing states three further uses: creating board decks (slide presentations for a company's board), generating insights from the user's data, and making informed decisions. It presents these as a native part of the user's AI workflow.

*How many tools does it have, and what are they called?*

Twelve tools, or named operations available to Claude, are listed for Campfire. In the listing's order they are `get_accounts`, `get_aging`, `get_budgets`, `get_contracts`, `get_departments`, `get_entities`, `get_tags`, `get_transactions`, `get_vendors`, `balance_sheet`, `cash_flow_statement`, and `income_statement`.

*Do any tool names match the subjects a user can ask about?*

Several names concern financials, among them `get_budgets`, `get_transactions`, and `income_statement`. None of the 12 names contains the word "projects" or "contacts." One name looks similar but is a different word: `get_contracts` refers to contracts.

*Where is it found?*

The listing's address is claude.com/marketplace/plugins/campfire, and the page carries an "Add to Claude" link.